**Download helpers and `[overwritten]` in the cookbook notebooks**

Every notebook in the Claude Skills Cookbook (the `skills` folder of anthropics/claude-cookbooks) includes helper functions for downloading the files that Skills generate. Files are overwritten by default. Rerunning a cell replaces an existing file, and the notebook signals the replacement by showing `[overwritten]` in its output. The three notebooks cover an introduction to Skills, financial applications and custom skills development.